**Q: I'm new here and lost. My company has "Claude Enterprise via AWS Marketplace" and also "a direct Anthropic account". Which one gives me an API, and where is each managed?**

Claude Enterprise procured through AWS Marketplace is a plan for claude.ai, the Claude chat product. It is not an API platform, and you manage it at claude.ai.

A direct Anthropic account covers the first-party Claude API along with claude.ai plans that Anthropic bills. Those are managed in the Claude Console and at claude.ai. Of your two, this is the kind of account that includes an API.

Neither one is Claude Platform on AWS, the Claude API platform billed through AWS Marketplace. Don't apply its guidance to the Enterprise plan, whose account and migration behavior differ; the Claude Help Center at https://support.claude.com is the place for that plan.